**Meeting notes sent or not: which activity shows it?**

Look for `meeting_notes_distributed` (the `MeetingNotesDistributed` object) in the compliance activity feed, `GET /v1/compliance/activities`. It records that notes written by the Claude Meetings assistant were distributed after the meeting, or that they could not be. The presence of the record therefore doesn't prove delivery. Read its `outcome` field, which says whether the notes were sent and is one of `sent`, `not_sent`, `failed` or `unspecified`.

To fetch only these records, filter by type:

```
GET /v1/compliance/activities?activity_types[]=meeting_notes_distributed
```

Keep paging until `has_more` is `false`, because a page can hold fewer than `limit` activities while more remain.